**The eight integrity flags of data-consolidate**

The data-consolidate skill in the Claude for Manufacturing plugin defines eight integrity flags, which are named values placed in a row's `integrity_flags` when the row fails a check after the join. They are `sign_convention`, `mixed_sign`, `end_before_start`, `duration_mismatch`, `ncr_part_differs`, `ncr_dated_before_wo`, `future_timestamp` and `units_conflict`. The first two apply to sales order and fulfilment rows, the next two to `downtime_events`, the two NCR flags to the `ncrs` tab, and the last two to any tab.